# Code review: retrieving a vault credential on Claude Platform on AWS

A pull request adds a script that reads one credential from a vault through the beta Retrieve a Credential endpoint. The team runs on Claude Platform on AWS. The submitted command was:

```bash
curl https://api.anthropic.com/v1/vaults/$VAULT_ID/credentials/$CREDENTIAL_ID \
    -H "Authorization: Bearer $ANTHROPIC_API_KEY"
```

**Comment 1: host.** This is the address of the direct Claude API. Claude Platform on AWS serves the credential from `https://aws-external-anthropic.$AWS_REGION.api.aws`, followed by the same `/v1/vaults/$VAULT_ID/credentials/$CREDENTIAL_ID` path.

**Comment 2: authentication.** Anthropic's AWS example signs the request with SigV4 and sends no API key. The `--aws-sigv4` flag takes `aws:amz:$AWS_REGION:aws-external-anthropic`, `--user` takes the access key ID and secret access key joined by a colon, and the session token travels in `x-amz-security-token`.

**Comment 3: Anthropic headers.** The endpoint accepts three optional headers: `anthropic-version` (a string), `anthropic-beta` (an array of AnthropicBeta values) and `anthropic-workspace-id` (a string). The submitted command sends none of them, while the AWS example sends all three. Please match it, with `anthropic-version: 2026-10-21`, `anthropic-beta: managed-agents-2026-04-01` and the workspace ID from `ANTHROPIC_AWS_WORKSPACE_ID`.

**Revised command:**

```bash
curl https://aws-external-anthropic.$AWS_REGION.api.aws/v1/vaults/$VAULT_ID/credentials/$CREDENTIAL_ID \
    -H 'anthropic-version: 2026-10-21' \
    -H 'anthropic-beta: managed-agents-2026-04-01' \
    --aws-sigv4 "aws:amz:$AWS_REGION:aws-external-anthropic" \
    --user "$AWS_ACCESS_KEY_ID:$AWS_SECRET_ACCESS_KEY" \
    -H "x-amz-security-token: $AWS_SESSION_TOKEN" \
    -H "anthropic-workspace-id: $ANTHROPIC_AWS_WORKSPACE_ID"
```

The script now depends on seven variables: the region, three AWS credential values, the workspace ID, the vault ID and the credential ID.